The key is fresh, the host is right, and the check in the form still fails. Nadia administers a self-hosted instance of her team's tool and has already regenerated the key twice while trying to connect it to Claude Tag, which lets Claude act in tools from Slack with its own credential.

The failure may say nothing about her key. Where a connect form has a **Test connection** button, the test can check the service's default host instead of the one she entered. A key for a regional or self-hosted instance can therefore fail the test and still work.

Nadia confirms that **Allowed websites** holds her instance's API host in place of the prefilled one, then saves. Claude Tag lets her save the connector even when the test fails, and the credential is sent only to the hosts she listed.